Three kinds of problem get three record shapes in the sample form of the claude-for-manufacturing intake form contract. A value stated contradictorily is logged with `line_no`, `field`, `values_found` (each value paired with a `source_ref`) and `why_it_matters`, in `ambiguous_register`. A value never stated is logged with `line_no`, `field`, `why_it_matters` and `should_have_come_from`, in `missing_register`. A requirement the plant's capability does not meet is logged with `constraint`, `requested`, `plant_capability` and `source`, in `constraint_violations`.

```yaml
ambiguous_register:
  - line_no: 1
    field: required_delivery
    values_found:
      - { value: "2026-11-03", source_ref: "EA-RFQ-2291.pdf:p1" }
      - { value: "week of Nov 10", source_ref: "EA-RFQ-2291.pdf:p2" }
    why_it_matters: "A week's difference decides whether current shop load can absorb it."
```